When tracing a Claude Platform on AWS call in CloudTrail, the resource it touched tells you which event type to look for. A request to a session, an environment or a memory store, such as `POST /v1/sessions/{id}/events`, is logged as a Data event. A request to a vault, a vault credential or a webhook, such as `DELETE /v1/vaults/{id}/credentials/{id}` or `GET /v1/webhooks`, is logged as a Management event.